Sentence supports and a vocabulary glossary belong on the above-level and at-level student materials as well as the below-level one. Limiting them to the Below tier would go against the instruction, which cites rubric O5 and reads "**all three** student materials (not Below only — rubric O5)". These two supports are the Universal Design for Learning (UDL) features that Claude applies by default under rule R8 of the ELA reference in the `k12-lesson-differentiation` skill, part of Anthropic's anthropics/k12-teacher-skills repository.